A 400 error partway through paging a cost or usage report from the Claude Enterprise Analytics API can come from editing the query between pages. Suppose a script reads page one with `products[]=chat`, adds `products[]=claude_code`, and reuses the continuation marker it received. That request fails, as it would after a change to `group_by[]`, `order_by`, the dates, or another filter. The marker is the pagination cursor, which belongs to the exact query that produced it. The fix is to send the new query with no cursor, starting from page one.